The `international-expansion` skill, in the employment-legal plugin of Anthropic's claude-for-legal repository, tells Claude not to hardcode certain figures when comparing an employer of record (EOR) with a legal entity: headcount break-even points, EOR markup ranges, setup costs and timelines. The skill's reason is that these vary by country and provider. Claude is to route such questions to tax/finance and to the EOR provider.